**Loops that expect only text and tool calls**

A loop over `response.content` that accepts only `text` and `tool_use`, and raises an error on anything else, can fail on a Claude API tool-use response, because the content may begin with a thinking block. The Claude Cookbook's Python example for `claude-sonnet-5-5` (recipe dated March 5, 2025) allowed for this possibility. With the Anthropic Python SDK, where `response` is the result of `client.messages.create`, the fix is to recognize two more types, `thinking` and `redacted_thinking`.

```python
for block in response.content:
    if block.type == "text":
        print(block.text)
    elif block.type == "tool_use":
        print(f"Tool: {block.name}({block.input})")
    elif block.type in ("thinking", "redacted_thinking"):
        pass
    else:
        raise ValueError(f"Unexpected block type: {block.type}")
```